A hobbyist game developer, Kenji, finds a bare percentage of context used hard to judge at a glance. He wants a little gauge that fills up as the Claude Code session goes on.

He can draw it in the Claude Code status line, the bar that runs a script, feeds it JSON session data on stdin and displays the output. The multi-line example builds a 10-character progress bar. It reads `context_window.used_percentage`, falls back to 0 if the value is null, and truncates it to an integer. Dividing by 10 gives the number of filled `█` blocks, and `░` pads the rest.

```python
#!/usr/bin/env python3
import json, sys

data = json.load(sys.stdin)
pct = int(data.get('context_window', {}).get('used_percentage', 0) or 0)
filled = pct // 10
bar = '█' * filled + '░' * (10 - filled)
print(f"{bar} {pct}%")
```

In this Python script, 47.8 becomes 47, which yields four filled blocks and six empty ones.